SEP-2567 (created 2026-03-11, Final) specified a clean-break rollout for the Model Context Protocol (MCP). Sessions were to be removed in the next spec version with no deprecation window. Servers that rely on session-scoped state stay on the older protocol version until they have migrated to explicit handles, the server-minted IDs that the model threads through tool calls.